**Reference: Tools in the Orshot Connector, Grouped by Name**

Orshot is an API that automates image, PDF and video generation. A user designs a template once, in the Orshot studio or via Claude, and then renders on-brand files from it with new data. The Orshot connector exposes tools to Claude, and their names share the prefix `orshot_`. The tools include the following.

| Group | Tools |
|---|---|
| Rendering | `orshot_batch_render`, `orshot_batch_render_template` |
| Templates | `orshot_create_template_design`, `orshot_duplicate_template`, `orshot_create_template_folder` |
| Workflows | `orshot_create_workflow` |
| URLs and embeds | `orshot_create_dynamic_url`, `orshot_configure_embed` |
| Account | `orshot_auth_status` |
| Uploads | `orshot_create_upload_url`, `orshot_confirm_upload`, `orshot_create_image_upload_url`, `orshot_confirm_image_upload` |
| Brand | `orshot_add_brand_color` |
| Social | `orshot_discard_social_post` |

A separate family of tools deletes things. Five of them apply to brand assets: `orshot_delete_brand_audio`, `orshot_delete_brand_color`, `orshot_delete_brand_font`, `orshot_delete_brand_image` and `orshot_delete_brand_video`. Four more apply to other objects: `orshot_delete_dynamic_url`, `orshot_delete_template`, `orshot_delete_template_folder` and `orshot_delete_workflow`.

Several of these names line up with capabilities that Orshot describes for the connector. Claude can organize templates in folders, and the folder tools come as a create and delete pair. Claude can mint signed dynamic URLs for OG images (link preview images) and embeds, and dynamic URLs likewise have both a create tool and a delete tool. Orshot also says that Claude can share templates with a team and switch between client workspaces.